Adding a connector (a remote MCP server on claude.ai) from Claude Code involves completing steps in the browser while the terminal waits. Those steps must be done under the same account and organization as your Claude Code sign-in, which is the action to take on seeing `isn't connected yet`; the command is still going at that point, except when the text begins with `Stopped waiting`. Pressing Enter after completing the claude.ai steps answers `Claude Code can't tell yet whether`, which doesn't end the run either. Both messages come from `claude mcp add --web`.